**I'm new to this. One of my plugin bundles says Draft in the Claude directory portal and another says Withdrawn. Is Anthropic looking at either of them?**

Neither one is in front of Anthropic. In the Claude directory developer portal at claude.ai/directory/manage, **Draft** on a plugin bundle means nothing has been sent to Anthropic yet. The next step is yours: select **Continue submission** to pick up where you stopped.

**Withdrawn** is different, because it asks nothing of anyone. For a withdrawn plugin bundle, nothing is under review and nothing is listed in the directory, and neither you nor Anthropic needs to act. Of your two plugins, only the draft is waiting on you.